**`speed` and its model requirement**

`speed` is one of the optional keys in the object form of `model` on a Claude Managed Agents agent, alongside `effort` and `inference_geo`. Giving it the value `"fast"` makes the agent use fast mode:

```json
{
  "name": "Triage assistant",
  "model": {"id": "claude-opus-5-5", "speed": "fast"}
}
```

The setting works only when the model named in `id` is one that has fast mode.